"Can I get a whole application that already uses the Claude API and is deployable?" A developer with this question is describing something that Anthropic keeps on GitHub. Applications that are built on the API and can be deployed go by the name Quickstarts, and the repository to open for them is https://github.com/anthropics/claude-quickstarts, under the anthropics account.